The backlog of a photo-printing startup contains a ticket titled "cron job: renew the album service login before it expires." Its agent reaches customers' album service through an MCP server (a server that supplies tools) secured with OAuth, and the access tokens are short-lived.

With Claude Managed Agents that ticket can be closed. OAuth credentials are kept in a vault, the resource that holds secrets for sessions, and Anthropic refreshes the tokens automatically using the stored refresh token.

The developer's work is to store the OAuth credential, refresh token included, with the SDK method `client.beta.vaults.credentials.create`, and to attach the vault to each session through `vault_ids`. The agent's own `mcp_servers` entry stays free of auth and declares only `{type, name, url}`. Automatic renewal works from the stored refresh token, so that token has to be in the vault.